**The "weather" entry for the C# MCP server on macOS and Linux**

The `weather` entry in `claude_desktop_config.json`, the configuration file of Claude for Desktop, registers the C# weather server from the Model Context Protocol (MCP) tutorial. On macOS or Linux it sets `command` to `dotnet` and supplies four arguments. The placeholder `/ABSOLUTE/PATH/TO/PROJECT` is replaced with the project's absolute path.

```json
{
  "mcpServers": {
    "weather": {
      "command": "dotnet",
      "args": ["run", "--project", "/ABSOLUTE/PATH/TO/PROJECT", "--no-build"]
    }
  }
}
```